After a blood test comes back with one value marked as out of range, a carpenter wonders whether he should change the dose of a medicine he takes. He has already connected his health records to Claude and considers settling the matter there.

The tool he connected is the Flexpa connector for Claude, and its marketplace listing sets a clear limit on its purpose. The listing states: "This connector is for reviewing your own records. It is not a clinical decision-making tool and does not provide medical advice." Within that purpose, the carpenter can ask about his lab panels and individual observations, see the reference ranges and abnormal flags, and look up his medications and prescriptions. Deciding whether to change a dose is a clinical decision, and Flexpa's connector is not meant for that. The records it is meant for reviewing are also his own.